Picking a model beyond the Claude 4 series for JSON that a schema describes leaves fourteen IDs to choose from. Sonnet offers `claude-sonnet-5`, `claude-sonnet-5-5`, and `claude-sonnet-5-6`, and Opus offers `claude-opus-5`, `claude-opus-5-5`, and `claude-opus-5-6`. Haiku has `claude-haiku-5-5`. Fable has `claude-fable-5`, `claude-fable-5-1`, and `claude-fable-5-2`. Mythos adds `claude-mythos-5`, `claude-mythos-5-1`, `claude-mythos-5-2`, and `claude-mythos-preview`. Every one supports structured outputs, although Claude 5.5 and earlier models follow some different rules and limits.